Five steps take a company from a name to a finished valuation: gathering company information, running comparable company analysis, building the discounted cash flow model, cross-checking the valuation, and delivering the output. The stated goal of that sequence is an institutional-quality model in which the trading data of comparable companies shapes the valuation ranges. This is the workflow that the DCF command prescribes, as defined in the financial-analysis vertical plugin of Anthropic's GitHub repository anthropics/financial-services.